On the web or in Claude Desktop, the speech feature that Anthropic lists as working is Claude's voice mode, where a person talks with Claude. In the Claude apps for iOS and Android, Anthropic lists two: voice mode again, and dictation, where a person speaks a prompt. This platform breakdown comes from the December 17, 2026 Claude changelog entry "More voice and dictation languages."